To speed things up, a patent-search assistant looks up each firm's link status at login, caches it, and assumes for the rest of the session that every Claude request will be charged to that firm.

The assumption doesn't hold. In Claude Platform OAuth linked billing (beta), `GET /v1/user_profiles/{id}` returns `connection_status.type`, and the value `connected` means that a connection to the app is active. A connection is the record tying the firm's Claude organization to the user profile that the app created for it. The status doesn't promise that a request bills the customer.

The login check can tell the app which firms have an active connection, but the request path needs its own handling. On every request that bills a customer, the assistant must handle the `403` codes and the two `402` billing errors, whatever status it saw earlier.